Amara is adding small pictures beside each entry in her team's Model Context Protocol (MCP) desktop client. Her renderer handles only SVG so far, and she wonders which other formats servers may send.

In MCP schema version 2026-07-28, a `ResourceTemplate` can carry an optional `icons` field, a set of sized icons that a client can display in its user interface:

```json
"icons": [
  {
    "src": "https://example.com/folder-icon.png",
    "mimeType": "image/png",
    "sizes": ["48x48"]
  }
]
```

A client that supports rendering icons MUST support at least `image/png` and `image/jpeg` (along with `image/jpg`). It SHOULD also support `image/svg+xml`, which is scalable but requires security precautions, and `image/webp`. Amara's SVG-only renderer misses both mandatory formats, so PNG and JPEG come first, WebP is the recommended next step, and her SVG handling needs those precautions.